An engineer customizing the sandbox pod spec finds that the pod's request for its work is rejected even though it sends a Kubernetes token. He needs to know exactly what the token must contain.

On the claim path of `cma-dispatcher` (anthropics/anthropic-cli, `-claim-mode sandbox_claim`, available on `v1beta1` only), a pod authenticates `GET /work-item` with a projected service-account token as its bearer. The dispatcher verifies it with a Kubernetes TokenReview for audience `cma-dispatcher`. Three things must hold:

- The token verifies for that audience.
- It belongs to `system:serviceaccount:<namespace>:<sandbox service account>`.
- It carries `authentication.kubernetes.io/pod-uid`.

The sandbox service account is set by `-sandbox-service-account`, which defaults to `cma-sandbox` and refuses `default`. The audience is the default of `-token-audience`. The resolved pod UID alone selects the work item.